A person meeting a dataset for the first time can get a general overview of it before writing any specific queries. Anthropic's Data Analyst plugin, found in the knowledge-work-plugins repository on GitHub, suggests one of its own commands for that moment. The command accepts a table name or a file and returns a data profile, and it is called `/explore-data`.

```
/explore-data <table_name or file>
```